**I wrote one helper that fetches labels for any file ID. Why does it only work half the time?**

*It calls Get file metadata. Chat attachments often return labels; files from projects never do.*

Your helper is seeing intended behavior. Claude's Compliance API can show Microsoft Purview sensitivity labels through Get file metadata and through the `files` entries of Get chat messages, but only for files in chats. For project files, `purview_sensitivity_labels` is always absent or `null` in both places.

A missing field doesn't prove that the file is unlabeled. It can still have a label, and the Activity Feed might show it, for example on a `claude_project_file_uploaded` activity. Give project files their own code path that reads the feed. The labels feature is in beta for Claude Enterprise.